The LegalZoom plugin from the Claude plugin marketplace is used in two stages. First, the user pastes or attaches a contract and types this command to get an AI-driven risk assessment:

```
/review-contract
```

Second, after reading the analysis, the user turns to the `attorney-assist` skill to schedule a consultation with a licensed attorney about any flagged issues. That skill requires a LegalZoom Business Attorney Plan.